**Glossary: OCSF terms used when mapping Compliance API Security posture activities**

**OCSF.** The Open Cybersecurity Schema Framework, an open schema for security events. Anthropic's Compliance API Security posture activities can be mapped into it.

**Schema version.** The OCSF release that an event follows, stated in `metadata.version`. For this mapping the value is always `1.6.0`. Validating against a different release calls for checking the mapped attributes against that release.

**Class.** The kind of event, given by `class_uid`. The activity `org_security_control_attestation_updated` uses class `3004`, Entity Management.

**Category.** The value in `category_uid`. For attestation events it is `3`, Identity & Access Management.

**Managed entity.** The thing that an Entity Management event reports an operation on. For attestation activities, it is the organization's attestation for a security control.

**Activity ID.** The operation, in `activity_id`. An attestation `action` of `attested` yields `1` (Create), `cleared` yields `4` (Delete), and `lapsed` yields `11` (Deactivate).

**Type UID.** A number computed as `class_uid * 100 + activity_id`. The three actions above give `300401`, `300404` and `300411`.

**Profile.** An optional attribute set, listed in `metadata.profiles`. The mapping adds `host`, because that profile carries `actor`.

**User actor.** An activity whose `actor.type` is `user_actor`. Only for this type, four fields are mapped: `actor.user_id` to `actor.user.uid`, `actor.email_address` to `actor.user.email_addr`, `actor.ip_address` to `src_endpoint.ip`, and `actor.user_agent` to `http_request.user_agent`. The last two targets lie outside the OCSF `actor` object.